Translating clinical know-how into data science models and custom code takes weeks, and Carta Healthcare skips that step for its Lighthouse abstraction platform, which uses Claude. The know-how arrives regularly as long explanations from clinical abstractors, the trained chart readers who prepare registry data, about how a specific data point works in practice. "Instead of spending weeks translating that into data science models and custom code, we use that feedback directly in the prompts," said Hannah Glaser, the company's Applied AI Applications Manager, in an Anthropic article published April 8, 2026.